**Prompt review: an orchestrator for Claude Fable 5 that plans too much**

*Submitted for review.* A team runs Claude Fable 5 as an orchestrator that takes tangled, multi-part requests and distributes them to subagents (helper agents working in parallel). Their draft prompt includes this line:

```text
Before starting, list every possible approach and describe each one to the user.
```

*On the model choice.* The fit is good. Relative to Claude Opus 4.8, Claude Fable 5 is better at navigating ambiguity, and it does well when handed a complex, multithreaded request and told to decide what comes next. It is also significantly more dependable at dispatching parallel subagents and sustaining them, and it reliably keeps up exchanges with long-running subagents and peer agents.

*On the draft line.* It asks for an exhaustive survey, which is the overplanning one wants to avoid on ambiguous tasks. Reconsider whether this instruction is still needed, as with any instruction carried over to Claude Fable 5 from an earlier setup.

*Suggested replacement.*

```text
When you have enough information to act, act. Do not re-derive facts already established in the conversation, re-litigate a decision the user has already made, or narrate options you will not pursue in user-facing messages. If you are weighing a choice, give a recommendation, not an exhaustive survey. This does not apply to thinking blocks.
```

This wording tells Claude Fable 5 to move when its information is sufficient and to skip facts and decisions that are already settled. It keeps discarded options out of user-facing messages and asks for a recommendation. Thinking blocks are explicitly left outside the rule.